**I set `CLAUDE_CODE_DEBUG_LOGS_DIR` but no log showed up. Doesn't setting it turn on logging?**

It doesn't. In Claude Code, `CLAUDE_CODE_DEBUG_LOGS_DIR` only overrides the debug log file path, which otherwise defaults to `~/.claude/debug/<session-id>.txt`. Debug mode has to be enabled separately, in one of three ways: the `--debug` flag, the `/debug` command, or the `DEBUG` environment variable.

```bash
export CLAUDE_CODE_DEBUG_LOGS_DIR="/home/you/claude-debug.txt"
claude --debug
```

For a single step, use the `--debug-file` flag, which enables debug mode and sets the log path at once. That is the simpler choice when you want the log of one run in a specific file.